A logistics company runs an MCP (Model Context Protocol) server over Streamable HTTP. Its backend lead, Tomás, wants the gateway in front of the server to see which warehouse a tool call concerns. His workaround so far is asking every client team to add a header of their own by hand.

SEP-2243 (created 2026-02-04, status Final) gives servers a standard way to request this. A server MAY add the `x-mcp-header` extension property to a parameter's schema inside the tool's `inputSchema`, which designates that parameter to be mirrored into an HTTP header:

```json
{
  "name": "check_stock",
  "description": "Check stock in a warehouse",
  "inputSchema": {
    "type": "object",
    "properties": {
      "warehouse": {
        "type": "string",
        "description": "The warehouse to check",
        "x-mcp-header": "Warehouse"
      }
    },
    "required": ["warehouse"]
  }
}
```

Conforming clients then send `Mcp-Param-Warehouse` with the argument's value. The annotation is the server's choice, made per parameter. Protocol changes after the proposal's finalization appear only in the current MCP specification.